Diligence, one of the four Ds in the 4D framework with Delegation, Description, and Discernment, is about taking responsibility for work done with the help of AI. The Claude Academy course "AI Fluency: Framework and foundations" has learners practice it in three forms: Creation Diligence, Transparency Diligence, and Deployment Diligence.